**What should our CI image's install line be for v2 of Anthropic's `ant` CLI?** It currently installs with Go at `@latest`. The build is green, so I assume we're fine as is?

A green build tells you nothing here. The old path keeps installing the latest v1 release, with no error or warning. Go requires a module at major version 2 or later to end its path in that version, so the CLI's module path is now `github.com/anthropics/anthropic-cli/v2`. Add `/v2` to your install line:

```bash
# Before: stays on the latest v1 release
go install 'github.com/anthropics/anthropic-cli/cmd/ant@latest'

# After
go install 'github.com/anthropics/anthropic-cli/v2/cmd/ant@latest'
```

This matters if you want Claude API version `2026-10-21`, since `ant` 2.0.0 is the first CLI version to use it.